**An `anthropic_access` entry just showed up in our Activity Feed. What does it mean, and how do I find out why it happened?**

It means that someone at Anthropic viewed your data. That event type is how Access Transparency on Claude Platform reports such access in the Compliance API Activity Feed. To learn why, look up the event's reason in the Access Transparency reason codes, which describe the types of reasons Anthropic would access content. If you also want to check the event itself, Access Transparency events can be verified with the transparency log. Note that the access may be older than the entry, since an event can arrive up to 2 business days afterward.